The content-strategy skill, part of Anthropic's Small Business plugin, builds its sales brief from actual sales data and never from category assumptions. Its recommendations therefore rest on what the business itself sold, not on general expectations about a type of product. The brief also names specific products with specific numbers. Both rules are listed under "What doesn't change" in the skill's reference file that adds Shopify and Stripe as data sources.